**Auth tab (`a`) of the MCP Inspector TUI**

The Auth tab in the MCP Inspector's terminal interface displays OAuth state for the selected HTTP or SSE server, including the decoded claims of the access token. It has two controls. **Use DPoP** is a toggle bound to `x`. **Clear OAuth State** is bound to `s`, and it also disconnects the connection if one is live.